A GitHub workflow that puts Claude on pull requests and issues does not have to authenticate with an Anthropic API key alone. Workload identity federation is a second way to use the Anthropic direct API, and three cloud providers are also options: Microsoft Foundry, Google Vertex AI and Amazon Bedrock. All of these authentication methods are supported by Claude Code Action.